Whether a Zero Data Retention (ZDR) organization or workspace has access to a Fable model in Claude Code is settled by the Covered Models policies rather than by Claude Code itself. Those policies apply because three models, Claude Fable 5, Fable 5.1 and Fable 5.2, are classed as Covered Models, for which data retention is required by default.